Two similar-looking values sit in the notes of a developer connecting a catering company's menu planner on Azure to Claude: a bare GUID, and the same GUID with `api://` in front. He has to tell Anthropic whom the token is intended for and is unsure which to enter.

In Workload Identity Federation (WIF), the federation rule's `audience` field must always equal the token's `aud` claim exactly. For a v2.0 Microsoft Entra ID token, `aud` is the client ID of the app registration that represents the Claude API audience:

```json
{
  "aud": "<APP_ID>",
  "ver": "2.0"
}
```

So he enters the bare `<APP_ID>` GUID. The `api://<APP_ID>` form is the registration's identifier URI, and the managed identity's own client ID appears separately in `azp`. Decoding a sample token confirms the value. If `ver` reads `1.0`, claim names and values differ.